`client.beta().organization().webhooks().create(WebhookCreateParams)` creates an organization webhook endpoint in the Anthropic Rust SDK. This beta method calls `POST /v1/organizations/webhooks`, and awaiting it returns `BetaNewOrganizationWebhookEndpoint`. That type is not the one the other single-endpoint calls return. `retrieve(WebhookRetrieveParams)` sends `GET` and `update(WebhookUpdateParams)` sends `POST` to `/v1/organizations/webhooks/{webhook_endpoint_id}`, and both of them return `BetaOrganizationWebhookEndpoint`.

```rust
// params: WebhookCreateParams
client.beta().organization().webhooks().create(params).await
// returns BetaNewOrganizationWebhookEndpoint
```